Three questions give a fast read on a Zoom Meeting SDK Electron app. Do init and auth succeed before the app tries to join or start a meeting? Does join/start run to completion once on the target platform, free of stale state? Do the audio, video and share controls react to the events they are expected to? The partner-built Zoom plugin for Claude calls these its quick probes, step 6 of the Meeting SDK Electron 5-Minute Preflight Runbook.